**Turning a repeated workflow into a slash command for the team in Claude Code**

Suppose you keep asking Claude Code to run tests and lint before each commit, and you want teammates to reuse the same routine by typing `/ship`. Write the workflow in Markdown and save it at this path:

```
.claude/skills/ship/SKILL.md
```

The general pattern is `.claude/skills/<name>/`, where the `<name>` folder gives the workflow its `/name`. What you have created is called a skill, and it is available for the whole team to use.